**Q: Here's my worry: a security check is set up properly, but turning on some unrelated option opens a second way in that skips it. Does Claude Security have a name for that?**

It has two, depending on what gets skipped. In the Configuration Interaction Audit, which is stage 3 of the attack-surface-analysis skill in the Claude Security plugin for Claude Code, split enforcement describes a check configured on one entry path while another option opens a second path to the same handlers without that check. Limit bypass describes a limit enforced on the primary path while another option enables an alternate path without the limit. Bypasses like these never appear in the check's own guard condition, so Claude enumerates the paths that reach the protected resource.